**Q: I see two `projects()` accessors under organization analytics in the Rust SDK. They're just aliases for one endpoint, right?**

No, they are two distinct methods. Both are in the beta namespace of the Anthropic Rust SDK and both take `ProjectListParams`, but they call different endpoints and return different types when awaited.

| Call | Endpoint | Returns |
| --- | --- | --- |
| `client.beta().organization().analytics().apps().chat().projects().list(...)` | `GET /v1/organizations/analytics/apps/chat/projects` | `Page<BetaAnalyticsProjectActivity>` |
| `client.beta().organization().analytics().projects().list(...)` | `GET /v1/organizations/analytics/projects` | `Page<BetaAnalyticsSessionProjectActivity>` |

The longer chain, which passes through `apps().chat()`, yields `BetaAnalyticsProjectActivity` items. The shorter chain, directly under `analytics()`, yields `BetaAnalyticsSessionProjectActivity` items, with `Session` in the type name. Swapping one call for the other changes both the path requested and the item type your code handles.